To stop teammates from overwriting each other's changes to their appliance-repair advisor, a small team keeps a shared spreadsheet cell reading "editing, hands off". People forget to fill it in, and edits still disappear.

Claude Managed Agents (beta) can replace the cell with optimistic concurrency: nothing is locked, and a write is refused when it was based on a stale copy. The editing tool includes `version`, a number of 1 or higher, in UpdateAgent along with the changed fields:

```
POST /v1/agents/{agent_id}
anthropic-beta: managed-agents-2026-04-01

{"version": 4, ...}
```

When the version sent does not match, the API returns 409. The tool can then reload the agent with GetAgent (`GET /v1/agents/{agent_id}`), show the teammate the current configuration and let them retry. The protection applies only to requests that carry the field, since an update without `version` is unconditional and the last write wins.